A biochemist at a startup is reworking an enzyme. She needs to see its known or predicted 3D shape, generate new amino acid sequences, and look up compounds that might bind. She wonders whether one Claude tool does all of it.

Claude Science splits this work over three plugins in the **Claude Science: Life sciences** set.

For the shape, the Protein structure plugin covers AlphaFold DB, EMDB, and RCSB PDB. For new sequences, the Protein design plugin does sequence design with ProteinMPNN, SolubleMPNN, and LigandMPNN. For the compounds, the Small molecules plugin covers BindingDB, ChEBI, ChEMBL, PubChem, Rhea, and ZINC22.

A request about a PDB entry therefore falls under Protein structure, a LigandMPNN run falls under Protein design, and a PubChem or ZINC22 lookup falls under Small molecules.